The designer of a home-renovation chat app needs a sentence to show when the assistant's action is blocked. A developer suggests printing whatever reason the server supplies, with the underscores swapped for spaces.

In Claude Managed Agents, that value is the `reason_code` inside the `evaluation` object of a tool-use event. The `auto` permission policy adds it to `ask` and `deny` outcomes, with values such as `high_risk` and `indeterminate`. It is meant for the client to branch on and keep in audit records, and it is not text to show end users. The app should store the code and write its own wording. In Python, with the event as a dict:

```python
def handle_denial(event, audit_log):
    nested = event.get("evaluation", {}).get("evaluated_permission", {})
    code = nested.get("reason_code")
    audit_log.append((event["id"], code))
    if code == "high_risk":
        return "The assistant wasn't permitted to take that step."
    return "That step didn't go through."
```

The last line also covers unrecognized codes.